**Worked example: six JSON objects from one Claude reply (Python)**

This example comes from the Claude Cookbook JSON mode recipe of March 3, 2024, which uses the legacy model Claude Haiku 4.5. The prompt asks for one dictionary of five athletes plus one more dictionary per athlete. Searching for "{" and "}" cannot separate six objects, so the prompt tells Claude which XML tags to put around each one.

```python
import json
import re
from anthropic import Anthropic

client = Anthropic()

message = (
    client.messages.create(
        model="claude-haiku-4-5",
        max_tokens=1024,
        messages=[
            {
                "role": "user",
                "content": """Give me a JSON dict with the names of 5 famous athletes & their sports.
Put this dictionary in <athlete_sports> tags.
Then, for each athlete, output an additional JSON dictionary. In each of these additional dictionaries:
- Include two keys: the athlete's first name and last name.
- For the values, list three words that start with the same letter as that name.
Put each of these additional dictionaries in separate <athlete_name> tags.""",
            },
            {"role": "assistant", "content": "Here is the JSON requested:"},
        ],
    )
    .content[0]
    .text
)

def extract_between_tags(tag: str, string: str, strip: bool = False) -> list[str]:
    ext_list = re.findall(f"<{tag}>(.+?)</{tag}>", string, re.DOTALL)
    if strip:
        ext_list = [e.strip() for e in ext_list]
    return ext_list

athlete_sports_dict = json.loads(extract_between_tags("athlete_sports", message)[0])
athlete_name_dicts = [json.loads(d) for d in extract_between_tags("athlete_name", message)]
```

The helper always hands back a list holding each string that sits between the named opening and closing tags. Since `athlete_sports` appears once, index `[0]` picks the only match, and `json.loads` turns it into a dictionary with entries like `'Lionel Messi': 'Soccer'`. The `athlete_name` tag appears five times, so a list comprehension parses every match and yields five dictionaries.

One line is model-specific. The final assistant message is a prefill, meaning the start of Claude's reply written by the caller, and only Claude Haiku 4.5 accepts it. Remove that line for Claude Opus 5.5, Claude Sonnet 5.5, Claude Fable 5.1 or Claude Haiku 5.5, which return a 400 otherwise. The tags themselves work on every model.